An onboarding workflow at an insurance brokerage creates accounts for new hires, and its developer assumes he must also assign every newcomer a personal Claude spending cap. He is about to add one write call per employee.

In Claude Enterprise, inheritance can make that step unnecessary. The Spend Limits API describes an effective spend limit, the limit applied to a member's spend, which is resolved from a hierarchy of scope levels. A member with no per-user override inherits the limit configured for their group (if the organization uses group-based limits), their seat tier, or the organization-wide default.

A new hire can thus be covered by a limit set at one of those levels. The developer can verify this with `GET /v1/organizations/spend_limits/effective`, which shows each member's resolved limit and its `source`, and save per-user overrides for people who need a different amount.